A Java code-review bot already has its history shrunk automatically at a token threshold, through a compaction edit in `contextManagement`. Its author now also wants to trigger a summary each time a pull request is finished, and plans to call `compactBeforeNextTurn()` on the same Anthropic SDK tool runner.

That call uses on-demand compaction (beta, header `compact-2026-09-04`), where the application decides when Claude summarizes. The runner builds that request from its own parameters and omits `contextManagement`, since the API does not accept it together with `compaction` on one request. While the field holds a compaction edit, however, the runner cannot compact on demand at all.

Each runner should use one kind of compaction. To summarize per pull request, remove the compaction edit. The field is `contextManagement` in Java and PHP, `ContextManagement` in C# and Go, and `context_management` in the other SDKs.